**Q: I've used Common Room for a while. Am I right that the Claude plugin is meant to limit searches of existing accounts to my own segments unless told otherwise?**

Yes, that is the default it is given. The Prospector usage guide in the Common Room plugin's prospect skill tells Claude that when querying `Organization` records, it should scope to the user's segments by default. `Organization` is the object type for accounts already in the Common Room workspace, and the user's segments are referred to as "My Segments". The guide lists not scoping to "My Segments" among its common pitfalls. The instruction is stated for `Organization` queries, the type that supports segment-based filters.